On a small product team, two engineers and a designer who writes only a little code want one tool that all three can use to get working software out the door. Cursor is aimed at that mix of people. Anthropic's Problem Solvers page describes it as an AI-native coding platform that helps engineers and less technical builders ship quality code through agents.

The breadth of that audience traces back to Michael Truell, Cursor's co-founder and CEO. He started coding at age 12 and fell in love with building without barriers. According to the page, he has been chasing that feeling ever since, and Cursor exists to give it to everyone who writes code.